# Questions and Answers on ChatPlace's AI Agent and Its Use of Claude

*What is AI Agent?*
It is the second product from ChatPlace, an AI growth platform for Instagram creators; the other is the content agent Virale. AI Agent handles direct messages (DMs) and comments in the creator's documented voice. Besides text, it reads voice messages, images, videos and forwarded content.

*How far into a sale does it go?*
According to Anthropic's case study, the whole sales loop closes without the creator needing to be online. The agent qualifies leads against the creator's actual products and pricing, re-engages conversations that go quiet, books meetings in Google Calendar, passes lead data into CRMs and processes payments.

*What do creators say they gain from ChatPlace?*
Active creators report 15-20 hours saved per week across DM management and content production. Reported revenue increases run 15-40%, attributed to faster lead response and consistent posting.

*Why did ChatPlace accept a higher model price?*
CEO Ilia Pankratov pointed out that the entire product is text, namely carousels, DM responses and Reels scripts, and that the quality of that text is the value proposition. "Claude models come at a premium, and we chose them anyway," he said. In his view, poor quality "destroys trust and kills retention" when AI represents a creator to paying customers.

*Does ChatPlace use this AI internally?*
It does. Customer support runs on Claude connected to the live backend, and the marketing team makes the company's content with Virale. Claude Code works across architecture, code generation, debugging and documentation, and ChatPlace reported engineering velocity roughly 3x faster.